**Q: Code with Claude: which cities, which dates?**

Anthropic scheduled Code with Claude, its series of one-day developer events, in three cities. San Francisco came first in the schedule on May 6, followed by London on May 19 and Tokyo on June 10.

| City | Date |
|---|---|
| San Francisco | May 6 |
| London | May 19 |
| Tokyo | June 10 |

These are the dates of the main Code with Claude events. Extended, a second event that Anthropic added for independent developers and early-stage founders, has its own dates.